The system prompt and the system card of Claude Opus 5 are hosted on separate sites. The system prompt, meaning the prompt Claude Opus 5 uses on claude.ai and the Claude apps, is listed within the Claude Platform release notes on platform.claude.com, at https://platform.claude.com/docs/en/release-notes/system-prompts/overview#claude-opus-5. The system card, which reports safety evaluations and deployment decisions for the model, is on www.anthropic.com, at https://www.anthropic.com/claude-opus-5-system-card.